**Writing the opening words of Claude's reply**

To control how a reply begins, whether to skip a preamble or to open in a fixed format, a developer can write the first words and let Claude carry on from them. In the Claude Messages API, those words go in an `assistant` message at the very end of `messages`. The technique is called a prefill, and it is accepted by non-retired Claude 4.5 and earlier models. A hand-written `assistant` message earlier in the array, followed by another `user` message, doesn't count as one; only the final position makes it a prefill.